Dr. Okafor runs a physician practice whose staff share a Claude Team plan. She wants them to draft referral letters from patient records, but she can't find any setting that allows patient health data.

What she needs is the HIPAA-ready version of Claude, which Anthropic offers to organizations that choose to process protected health information (PHI) through Claude. It is available on Enterprise plans only, and both self-serve and sales-assisted Enterprise plans qualify. Team plans can't enable HIPAA, and neither can the individual plans: Free, Pro, Max, and Ultra. The practice therefore has to be on an Enterprise plan first. After that, the organization's Primary Owner can enable HIPAA under Organization settings > Data and privacy, although some Enterprise organizations can't turn it on from settings.